Consider what Claude might touch while filling in a PDF form with an Agent Skill. The main instructions load when the Skill is triggered, from `SKILL.md`. The form-filling guide, `FORMS.md`, loads as needed, and so would the API reference in `reference.md` or the usage examples in `examples.md`. A utility script, `analyze_form.py`, is run and not loaded. It lives in `scripts/` with `fill_form.py` for form filling and `validate.py` for validation. Together these files make up one possible complete Skill directory, named `pdf/`.